**Q: I'm new to email marketing and have just installed Anthropic's Marketing plugin. What kinds of email series does it have templates for, and do I have to follow them exactly?**

The plugin's `email-sequence` skill, which you run with `/email-sequence`, includes templates for eight sequence types: onboarding, lead nurture, re-engagement, win-back, product launch, event follow-up, upgrade/upsell and educational drip. Each template gives a range for the number of emails, a time span and an ordered list of email themes. You are not tied to them. The skill describes them as "starting frameworks" and tells Claude to adapt length and content to the user's goal and audience.